**Q: My understanding is that the curl examples for Claude Managed Agents carry over directly to the Python SDK. Is that right, and is there a CLI too?**

A: Yes, according to the API reference in Anthropic's launch-your-agent skill. It describes two equivalent surfaces for Claude Managed Agents, curl and the `ant` command-line tool, and says the Python and TypeScript SDKs mirror them exactly. SDK calls follow the pattern `client.beta.<resource>.<verb>`, so the resource and action you use in curl or `ant` name the matching SDK method. The CLI is installed with Homebrew:

```bash
brew install anthropics/tap/ant
```

Its commands look like `ant beta:agents create` for making an agent and `ant beta:agents update` for changing one.